An order-status bot has four tools, and a nightly job runs all of its tools on each request. Neither should make Claude search a catalog before acting. The bot is under the 10-tool mark, and the job has no tool that a request leaves unused. A third case gets the same answer: tool definitions that come to less than 100 tokens when added together. In each situation the developer leaves the Claude API tool search tool out and relies on standard tool calling, where definitions load into context from the start.